Tracking how much a Claude Managed Agents (beta) session has consumed so far takes one event type. It reports usage totals accumulated over the session together with the tracked list cost, captured as a snapshot. The budget comes along too, on the condition that the session has one. In the session's events, this snapshot has the type `session.usage`.